**Release status: memory stores in self-hosted sandboxes**

Memory stores in self-hosted sandboxes are a beta feature of Claude Managed Agents, and the beta status holds on every model. The feature lets a session on your own environment attach stores that your worker downloads and syncs. It is offered on the Claude API, through Managed Agents. Beta headers give access to features before they join the standard API, and this one requires:

```
managed-agents-2026-04-01
```